# Runbook: Retiring a Plugin Nobody Seems to Need

Use these steps before deleting an organization-owned plugin from a Claude Enterprise organization. Most of them go through the Plugins API, the administrative API for inventorying and managing the organization's plugins.

**1. Confirm that it is idle.** The Plugins API does not report activity. Which plugins and skills members use, and how often, comes from the Analytics APIs, so start there. They also cover usage of plugins that Anthropic publishes, which never appear in the Plugins API inventory.

**2. Look the plugin up.** Call `GET /v1/organizations/plugins/{plugin_id}`. If the ID is unknown, `GET /v1/organizations/plugins` lists the organization's plugins.

**3. See who has access.** For an organization-owned plugin, read `GET /v1/organizations/plugins/{plugin_id}/installation_settings`. If the plugin turns out to be a member's own, the matching read is `GET /v1/organizations/plugins/{plugin_id}/shares`, which shows who that member shared it with. Shares are read-only, so the API offers no call to revoke one.

**4. Ask whether the version is the real problem.** If use fell after a poor release, `POST /v1/organizations/plugins/{plugin_id}` chooses the version members are served and can roll back or promote. A `POST` to `/v1/organizations/plugins` without an ID does something different: it uploads a new plugin.

**5. Delete.** Send `DELETE /v1/organizations/plugins/{plugin_id}`.

**Scopes for this runbook.** Plugins API calls need an Enterprise Admin API key. Steps 2 and 3 are `GET` requests, which accept `read:plugins`. Steps 4 and 5 use `POST` and `DELETE`, which accept `write:plugins`. One key may carry either scope or both, so a single key holding both covers steps 2 through 5. Some endpoints accept other scopes too, and two other scopes also allow reads.